**Q: Once the replacement MCP tunnel is live in Claude Enterprise, our custom connectors will switch over by themselves, right? The first tunnel was archived after a compromise.**

They won't. Archiving is permanent, and you add the connectors again afterward with new URLs.

There are two separate jobs. First, an Owner (Owner or Primary Owner) opens **Organization settings > Connectors** at https://claude.ai/admin-settings/connectors and removes every custom connector that points at the old tunnel domain. If this tunnel's connectors have already been removed, the Owner skips that job. Second, while you set up the new tunnel through the Helm or Docker Compose setup, with new tokens and a new certificate authority, you add the connectors again.